A team on Bedrock that depends on a retired Claude Opus model with a 32K output limit has one such version left there: Claude Opus 4.1. On Claude Models on Google Cloud (Google managed), the retirement exception covers both Claude Opus 4.1 and Claude Opus 4. Either model takes 200K tokens of context and costs $15 input and $75 output per MTok (million tokens). Outside those exceptions both are retired, and the latest Claude models are the recommended default where possible.